**True or false: model gateways in self-hosted Claude Managed Agents**

These statements concern a self-hosted Claude Managed Agents server that sends model calls through a model gateway. Decide on each before you read the answer.

**"Any provider lets me turn streaming off."**
False. The switch is `inference.gateway.streaming`, and it belongs to the `gateway` provider. Replies stream unless the server is on that provider with the setting off, so a server on another provider has to move to `gateway` first.

**"On the `gateway` provider, streaming stays on until I disable it."**
Not for every format. With `bedrock-invoke` or `vertex-raw-predict`, the `streaming` setting starts out off.

**"Moving to the `gateway` provider only means changing the provider."**
False. Some settings aren't accepted by `gateway`, and `inference.model_fallback` is one example. Remove them before you switch. If one remains, the server won't start.

**"When every turn fails, I should disable streaming right away."**
False. Begin with the model gateway's address and its credential. Turning off streaming answers a narrower cause, a gateway that refuses streamed calls, and it's the choice only when you can't make the gateway accept them.

**"A server on `bedrock-invoke` with the default setting is failing every turn, so streaming is the likely cause."**
False. A refusal of streamed calls breaks turns only while streaming is on, and that format has it off by default. Check the address and the credential, and then read the gateway's log for a refused part of the request.